`/v1/user_profiles` can't be called on Microsoft Foundry. For Claude in Microsoft Foundry deployments hosted on Anthropic, you create user profiles in an organization on the Claude API and link the organization holding your Foundry resource to it. Until the link exists, any request carrying the ID of a user profile from your Claude API organization returns a `400`.